Every call a Claude agent makes to a tool that can move money should wait for a person's approval, even when the system prompt already tells Claude how to treat payments. Prompt text steers Claude without enforcing the outcome. A second precaution is testing on the tasks your agent really performs, since added instructions of this kind may alter Claude's handling of routine work. Both points apply to the "Payments, account numbers, and financial records" block that Anthropic recommends for agents dealing with payments, account numbers, or figures others rely on.